A technical writer named Owen runs Claude Code in `acceptEdits` mode. Today he asked Claude to reword the text that his spinner add-on displays, and he was prompted for approval on every edit. He suspects that his settings have broken.

Nothing is broken. Owen started the session with this command:

```bash
claude --plugin-dir ./first-mod
```

The `--plugin-dir` flag loads a plugin directory for one session without installing it. His add-on is a mod, a Claude Code plugin whose JavaScript or TypeScript functions run when events happen (v2.1.287 or later). Claude Code treats any directory loaded with `--plugin-dir` as a protected path. In the `default` and `acceptEdits` permission modes, that means the user is asked to approve each of Claude's edits to the mod. Owen approves them one at a time, and the mod reloads once Claude's turn ends.